**In Python, which argument goes first when clearing a group's plugin install preference: the plugin or the group? I keep second-guessing it.**

The group goes first. In the Anthropic Python SDK, `installation_settings.remove` takes the target positionally and the plugin as the `plugin_id` keyword argument:

```python
client = anthropic.Anthropic()

removed_setting = client.organization.plugins.installation_settings.remove(
    "rbac_group_01F3xQqQzXyWvUtSrQpOnMlK",
    plugin_id="plugin_01Hq3vX8kZcN2mB7pR4tY9wL",
)

print(f"plugin_id: {removed_setting.plugin_id}")
```

The target is either a group's `rbac_group_` ID, as here, or the literal `organization`. This method calls the Plugins API, which serves Claude Enterprise organizations only, and it needs an Enterprise Admin API key with the `write:plugins` scope. It works on organization-owned plugins, and a target without a setting of its own returns `404`.